Refused connections and absence from the agent MCP server picker share a possible cause on Claude Platform's MCP tunnels (research preview). Anthropic has to verify inner TLS to your proxy, and it does so against the certificates registered on the tunnel. With nothing active to verify against, the tunnel accepts no connections and stays hidden from the picker in the Claude Console. What such a tunnel lacks is an active CA certificate, added in the **Certificates** section of its detail page.